Adding a second host to an allow rule can silently drop the first. If a Claude Tag Bundle's rule names `status.example.com` and the update sends only `uploads.example.com` in `hosts`, the rule then names just the new host. Both must appear in the request for both to remain. The cause is list replacement: when a domain entry is updated through the Claude Tag API (beta, Claude Enterprise only), each list sent, whether `match.hosts` or `match.methods`, takes the place of the stored list in full.